A parent on a campus tour asks why a university would put AI in every student's hands, and whether the point is just to show off new apps. Jeff Rubin, Senior Vice President and Chief Digital Officer at Syracuse University, framed the decision to push forward with Claude around learning. "AI is going to be a life skill," he said in Anthropic's case study. He also said, "AI isn't just a tool we hand our community, it's a skill we teach them to use well." For Rubin, preparing students to work with AI is as important as any single product the university builds on it.